**Q: I assumed the Android guide in the Zoom plugin for Claude was validated only against setup docs, with nothing on errors or custom interfaces. Is that right?**

No, the coverage was wider than setup. The Meeting SDK Android Guide, part of the partner-built Zoom plugin in the GitHub repository anthropics/knowledge-work-plugins, has a validation snapshot that lists what its crawled docs path includes. Six entries are named: `get-started`, `integrate`, `start-join-mtg-webinar`, `default-ui`, `custom-ui` and `resource/error-codes`. The last two answer the doubt directly, since `custom-ui` and `resource/error-codes` were both in the crawl. The guide introduces the list with the word "includes", so these six are the paths that it names, without a claim that they are the only ones.